A sales representative named Tomás has a call in ten minutes and needs a quick fact about the company he is about to pitch. He doesn't want a long report, only a direct and current answer from Claude.

Web search is the right Claude feature here. It is best for straightforward, factual queries that can be answered with one or two tool calls, meaning one or two actions Claude takes, such as running a search. Getting info about a specific company is a typical example of that kind of query.

Claude's research feature would be more than Tomás needs, since it is designed for comprehensive gathering that takes five or more tool calls over 1-3 minutes. Extended thinking also misses the mark, because it suits reasoning tasks that don't require recent info from the web. With web search enabled, Tomás simply asks his question.